Lena is building an internal dashboard that lists every graded writing job her team launches. She wants to record an identifier for each job, along with what was asked and when it was processed, without inventing her own IDs.

The response from starting an Outcome in Claude Managed Agents (beta) carries those values. An Outcome is a writer-and-grader loop started by a `user.define_outcome` event. In the Python SDK, with `client` an `anthropic.Anthropic()` instance, `session` an existing session and `outcome_event` her event dictionary:

```python
response = client.beta.sessions.events.send(
    session.id,
    betas=["managed-agents-2026-04-01"],
    events=[outcome_event],
)
event = response.data[0]
print(event.id, event.outcome_id, event.processed_at)
```

The call returns a `BetaManagedAgentsSendSessionEvents` object. Its `data` list holds a `BetaManagedAgentsUserDefineOutcomeEvent` with an event `id` (prefix `sevt_`), an `outcome_id` (prefix `outc_`), and the `description`, `rubric`, `max_iterations` and `processed_at` values.